**I just found the KYC Screener plugin for Claude and I assumed it was a single tool. Is that right, or are there several pieces inside it?**

There are several pieces. The KYC Screener plugin on the Claude marketplace lists four items under what's included. Three are skills: kyc-doc-parse, which turns an onboarding packet into structured KYC (know your customer) fields; kyc-rules, which applies the firm's rules grid to that parsed record; and xlsx-author, which writes a .xlsx file to disk. The fourth is a component named kyc-screener, which parses the packet, runs the firm's KYC/AML rules engine, screens against sanctions and PEP (politically exposed person) lists, and flags gaps for escalation.